**Claude Desktop installers for macOS**

Claude Desktop has two macOS installers. The `.dmg` is downloaded from claude.com/download, and the user installs it by dragging **Claude.app** to Applications. The `.pkg`, called Claude PKG, is the one to deploy with MDM to Macs with standard user accounts, and it is served from this URL:

```
https://claude.ai/api/desktop/darwin/universal/pkg/latest/redirect
```

Both are installer options for Claude Desktop on third-party (3P), the standard app plus a managed configuration that activates third-party inference mode.